**Q: When Claude helps me write code against the Claude API, how can I give it current reference material?**

Use the Claude API skill, released April 29, 2026. It is an open-source Agent Skill that supplies Claude with up-to-date reference material for building on the Messages API and on Claude Managed Agents, across eight languages.

If you work in Claude Code, you already have it, because the skill is bundled there. It is also published in the Anthropic skills repository, under `skills/claude-api`:

https://github.com/anthropics/skills/tree/main/skills/claude-api

Since it is open source, you can read the reference material in that repository yourself.